Eligible end customers are the only ones who can receive Enterprise Frontier Safeguards (EFS) through an offering classified as promptable. An end customer is a customer of the business that offers EFS. The rule also fixes a point in time: each end customer has to be eligible when the business first serves them. The rest of a promptable offering's end customers can still be served, but with standard data retention and human review.